**Q: Hi! We're making a museum guide with Claude, and IDs from a lookup table would feel robotic. Can it write real prose and still be non-promptable?**

A product that replies in sentences has its own output guardrail on Claude Platform: use sources you control. Non-promptable status needs limits that the product enforces, so there are two steps. First, have Claude answer only from your own content, such as your exhibit descriptions. Second, check each reply against that content with citations, the Claude API feature that ties statements to source material, and do the check before the visitor sees the reply.

One constraint affects your request design. Citations and structured outputs can't be combined in one request, so a request that uses citations for this check can't also use structured outputs.